To get an ID token from signing in with Claude, a beta feature, an app has to ask for `openid`, alone or with other sign-in scopes, as in `openid email`. Where the request parameters go depends on the request style: a pushed authorization request puts them in the body, and a standard one puts them in the query string. In both styles the requested scopes belong in the `scope` parameter, which cannot be omitted.